Claude Code's PR status badge, the footer link that shows the review state of your branch's open pull request, refreshes as soon as certain commands succeed in the session. Those are a `git push` and any `gh pr` command that changes the pull request, such as `gh pr create` or `gh pr merge`. When `CLAUDE_CODE_DISABLE_NONESSENTIAL_TRAFFIC` is set, Claude Code doesn't check pull request or merge request status.